`deployment_run.succeeded` in Claude Managed Agents webhooks means that a scheduled run created its session. It does not report on the work inside that session: fetch the deployment run for its `session_id`, then subscribe to the session events to follow the work. `deployment_run.failed` means that the scheduled run did not create a session. In that case, fetch the deployment run and read `error.type` and `error.message`. Both events identify the run through `data.deployment_run_id`.